One half of a language school's team builds a tutoring agent in the Claude Console. The other half writes a placement-test service that calls the Messages API directly. Both need the lesson database tools on the school's private network, and each wonders how Claude is told where those tools are.

The school runs an MCP tunnel on Claude Platform (research preview), which gives every exposed Model Context Protocol (MCP) server a hostname under the tunnel domain, for example `docs.<your-tunnel-domain>`. That hostname is what Claude needs, and there are two ways to supply it:

1. **For the agent:** attach the tunnel hostnames to it in the Claude Console.
2. **For the placement-test service:** pass the hostnames to the Messages API through the MCP connector.

The beta header for MCP tunnels on Claude Platform is `mcp-client-2026-11-21`.